**Rules that match the issuer URL**

Issuer-URL rules in your other services need the HTTPS address added when you move a self-hosted Claude Managed Agents identity provider off `http://`, which an upgrade from 0.17.0 or earlier requires. Check four places:

- Your own authorization service's rules and grants
- Rules on the `actor_iss` claim of agent tokens
- Rules on headers that you fill with `from: creator_issuer`
- Rules on `principal.issuer` in callback requests for short-lived tokens

A deny rule that you miss silently stops applying.